Hannah, a mobile developer, wants a record of everything Claude Code attempts in her shell. She attached a logging command that runs after each Bash call, yet commands that failed never show up.

Her hook, a command that Claude Code runs at a lifecycle event, sits on `PostToolUse`, which fires only after a tool call succeeds. Claude Code offers these events around tool execution:

- `PreToolUse` fires before a tool call executes and can block it.
- `PostToolUse` fires after a tool call succeeds.
- `PostToolUseFailure` fires after a tool call fails.
- `PostToolBatch` fires after a full batch of parallel tool calls resolves, before the next model call.

Hannah can add a second hook under `PostToolUseFailure`, or log each attempt beforehand by placing `jq -r .tool_input.command >> ~/.claude/bash.log` under `PreToolUse` with `"matcher": "Bash"`.